A customer furnishing a room, preparing for an event, or packing for a trip can describe the goal and receive a coordinated set of items that fits a budget. Someone with a single need gets a catalog search, a comparison of finalists, a shortlist, and a recommendation. The chosen items go into the cart, and the store's own checkout takes over from there. These abilities belong to the shopping agent in the open-source Claude for commerce blueprint.